An architecture studio tracks where Claude is deployed by logging each provisioning call that its own tooling makes. During a review, a project lead mentions a Slack channel where Claude has been helping for weeks, and the log has no trace of it.

The log covers one of three routes. In Claude Tag, a channel becomes set up, meaning that it gets a settings record, when your code calls Set Up Slack Channel, when a person sets it up in claude.ai, or when Claude is first used in it. First use usually happens when a person adds Claude to the channel in Slack. The last two routes involve no API call from the studio.

To see channels however they arrived, the developer queries List Slack Channels in the Claude Tag API (beta, Claude Enterprise organizations only) with the required `slack_workspace_id` parameter.